**Is the Claude API's `retry-after` value in milliseconds?** *I've been treating it that way, and my retries keep failing.*

The unit is seconds. The `retry-after` response header tells you how many seconds to wait until you can retry the request, and a retry sent sooner might fail. Reading a value of 10 as milliseconds means you resend long before the wait is over. While you fix the unit, also handle the case where the header is missing, because not every 429 response includes it. The 429 returned when your organization has reached its monthly spend cap never carries `retry-after`, so your handler can't assume that a number will be there to parse.